**Q: All our Cowork Content capture boxes are unticked and we've never saved them. How do I make "nothing selected" the official setting?**

Go to **Organization settings > Data and privacy** and, under **Monitoring**, click **Save with none selected**. This route applies when the checkboxes show for your organization and no selection is saved yet. The button shows once your other changes are saved, so save those first if you can't find it.

A saved selection counts as set even when every checkbox is clear. That matters for Cowork sessions that also follow the `otlpContentCapture` device key, because when both settings are set, OpenTelemetry events carry only content that both include. Cowork monitoring is on Team and Enterprise plans.